# Worked example: a documentation-reading agent in Terraform

A team wants a Claude Managed Agents agent that fetches pages from one documentation site, limits how much fetched text enters context, and has its own permission policy for edits. The `anthropic_beta_agent` resource of the Anthropic Terraform provider, currently a public beta, expresses this through the per-tool overrides in `tools.agent_toolset_20260401.configs`.

```terraform
resource "anthropic_beta_agent" "example_beta_agent" {
  model = { id = "claude-opus-5-5" }
  name  = "My First Agent"
  tools = [{
    agent_toolset_20260401 = {
      configs = [
        { web_fetch = {
          allowed_domains    = ["docs.example.com"]
          max_content_tokens = 10000
        } },
        { edit = { permission_policy = { always_ask = {} } } },
      ]
    }
  }]
}
```

**The domain.** With `allowed_domains` set, `web_fetch` fetches only URLs whose host is `docs.example.com` or one of its subdomains. The entry is a plain hostname with no scheme, port or path. The team could list up to 64 hostnames, but it could not pass an empty list, which is rejected, and it cannot add `blocked_domains` alongside this attribute.

**The size.** `max_content_tokens` is the maximum number of tokens of fetched text content to include in context per call. The value 10000 is this team's own choice. A PDF on the same site would not be limited by it, because the cap does not apply to binary content such as PDFs.

**The approval.** A tool's `permission_policy` controls whether its calls are auto-approved or require confirmation. For `edit`, as for `glob`, `grep` and `read`, the optional nested attributes are `always_allow`, `always_ask` and `auto`. The team picked `always_ask` and wrote it as `{}`, since no fields are defined inside any of the three.